What If the Steward Built This, a Claude marketplace plugin by Lex from SigmaStudioz, describes its approach in three parts. Its listing says to build on what only the team has, to guard the core, and to make the work "outlive any one person, vendor or copy." The third part names three things that the work should not depend on for its survival: a single individual, a single supplier and a single copy.